**A chatty reply where sentiment scores were expected**

"That sounds like a great cooking win! What did you make?" is how Claude Haiku 5.5 began its answer to the tweet "Holy cow, I just made the most incredible meal!" The developer had wanted a call to a tool named `print_sentiment_scores`, but the request intentionally included no well-written prompt explaining that goal, and the model was free to use no tool. That freedom came from `tool_choice` being `{"type": "auto"}` in the Claude API request, as demonstrated in the Claude Cookbook's "Tool choice" notebook, published May 15, 2024.